**Q: I allowed my Claude widget to use a website and my location. I figured I could undo that with a Permissions switch, like for a connected app. Right?**

Not for those two. With custom widgets in Claude for iOS (beta on the Pro, Max, and Ultra plans), the Permissions switch covers connected apps and Claude. The way to take back access to websites or to your location is to delete the widget.

For location there is one more option: open your iOS Settings and turn off location for Claude. That stops new location readings.